**Silent loss in memory conflicts**

Memory conflicts in Claude Managed Agents self-hosted sandboxes (beta) are silent from the agent's point of view. A conflict is a memory that changed in both the store and the sandbox since the previous sync. When the worker resolves one in the store's favor, the agent's edit or deletion is dropped and nothing informs the agent. The worker writes a warning to its log, and that warning is the only sign that anything was lost.